**How to prepare a change request for an MCP tunnel upgrade**

This procedure is for an MCP tunnel in Claude Enterprise that already runs release 3.0.0 or later and needs a newer one. It produces the facts that a reviewer will want in the request.

1. **Confirm the starting point.** In **Organization settings > Tunnels**, a tunnel with a **Connect tokens** section, no **Beta** badge, and no **Beta token** is on release 3.0.0 or later. A `3.0.0-alpha` release uses different values and image names, so contact your Anthropic account team for those steps before you create a token or upgrade.

2. **List the images by their current names.** Write down `tunnel-gateway`, the proxy, and `tunnel-client`. If an old template mentions `mcp-proxy`, it dates from the research preview's Helm chart 2, which used that proxy image and had no equivalent of `tunnel-client`.

3. **Record the target version and digests.** Each MCP tunnel release is published with its version and digests. Copy the chart version and the three digests, each of which starts with `sha256:`. Don't take them from the registry, since older signed releases pass the signature check too.

4. **Describe the configuration in scope.** MCP tunnel configuration consists of proxy settings and chart values, so give the request a heading for each. On Helm, name the `values.yaml` file and the install name, which is `mcp-tunnel` unless you chose another. On Docker Compose, name the deployment directory.

5. **Put verification first in the plan.** Helm, Argo CD, and Docker skip signature checks. State that no file changes until the release passes verification.

6. **Count the installs.** The upgrade steps are repeated for each install of the tunnel stack.